If a Claude Enterprise member was signing in to an app such as Claude Code around the time their lost laptop was being dealt with, a single sign-out is not enough. The same holds when a sign-in later than the first request turns up in the Activity Feed or the audit log export. Wait 5 minutes, let the member know that newly started sessions will be ended too, and then repeat the Admin API's beta call `POST /v1/organizations/users/{user_id}/sign_out`. Where that call can't be sent, **Sign out everywhere** on the Members page of claude.ai organization settings is the fallback.